A developer who needs the canonical definition of the Zoom Clips endpoints can find it as OpenAPI JSON at https://developers.zoom.us/api-hub/clips/methods/endpoints.json, while the base URL for the API itself is `https://api.zoom.us/`. Both addresses are listed under the heading "Canonical Source" in `clips.md`, the Clips reference in the rest-api skill of the partner-built Zoom plugin for Claude in the anthropics/knowledge-work-plugins repository.